On the first day of building a recipe-adaptation app with the Claude API, a developer picks the fastest model and cuts his prompt to two lines because he fears slow replies. The gluten-free substitutions come back mediocre, and he can't tell whether better ones were ever possible.

Anthropic recommends the opposite order. First engineer a prompt that works well without model or prompt constraints. Only afterward apply strategies that reduce latency, the time the model takes to process a prompt and generate an output. Reducing latency prematurely might prevent a developer from discovering what top performance looks like.

For the recipe app, that means writing the full prompt, choosing a model without regard to speed, and refining until the substitutions are good. He can then try a faster model, fewer tokens, or streaming, and compare results with the quality he has already seen.